**What's on the Data retention page in the Claude Console for Claude Platform on AWS? A colleague's screen shows things mine doesn't.**

At `platform.claude.com/data-controls/retention` you'll find two conditional items. The **HIPAA compliance** card needs the Admin role and is for organizations with an active private offer; enabling HIPAA readiness from it is permanent, and an administrator can't disable it. The **Encryption keys** section shows while **Organization** is selected in the dropdown menu at the top of the page, and it's where the Admin role registers AWS KMS keys. If your view differs from your colleague's, compare the role each of you signed in with and the dropdown selection.